**Worked example: reconciling 27 operations with 19 paths in the Zoom Marketplace API**

The Marketplace reference in the Zoom plugin, part of Anthropic's knowledge-work-plugins repository, reports 27 endpoint operations, 19 path templates and 3 tags. An operation is one HTTP method on one path, so a path template that accepts several methods contributes several operations.

Start with the tags. App holds 23 operations, Apps holds 1 and Manifest holds 3, which sum to 27.

The Apps tag is the simplest, with one operation on one path: `POST /zoomapp/deeplink` (`generateAppDeeplink`) generates an app deeplink. The other deeplink endpoint, `POST /marketplace/apps/{appId}/deeplink` (`GenerateZoomAppDeeplink`), generates a Zoom App deeplink and counts toward App.

Manifest fits three operations onto two paths. Validating an app manifest is `POST /marketplace/apps/manifest/validate` (`validatingManifest`). The path `/marketplace/apps/{appId}/manifest` then serves twice, with GET exporting a manifest from an existing app (`getAppManifest`) and PUT updating an app by manifest (`updateAppByManifest`).

Within App, four basic operations occupy two paths:

```
GET    /marketplace/apps            ListApps      (list apps)
POST   /marketplace/apps            CreateApps    (create apps)
GET    /marketplace/apps/{appId}    getAppInfo    (app information)
DELETE /marketplace/apps/{appId}    deleteApp     (delete an app)
```

So far, three shared paths account for three extra operations. The other five come from `/marketplace/app/event_subscription` (three methods), `/marketplace/app/event_subscription/{eventSubscriptionId}` (two methods) and `/marketplace/apps/{appId}/requests` (three methods). Adding these 8 extra operations to the 19 paths gives 27.